**Turning a streamed JSON response into a Java object**

Streaming is compatible with Claude structured outputs, but the JSON comes in across stream events and deserialization must wait until all of it is in hand. The Claude Java SDK handles this in two stages: gather the stream into a complete `Message`, then convert that into a `StructuredMessage` whose JSON is deserialized into your class automatically. The gathering is done by `MessageAccumulator`, and the conversion call is `MessageAccumulator.message(Class<T>)`.